An unfamiliar property in the `context_usage` object that a TypeScript Agent SDK application receives with a `/context` result can safely be skipped. New data arrives as optional fields, and Claude Code doesn't reshape the existing ones to make room. The intended handling is to pick out known fields, such as `total_tokens` or `categories`, and leave the rest alone. This additive policy applies to `SDKContextUsage`, which Agent SDK v0.3.232 and later export.